**Blocking a halted turn from resuming when a budget changes**

A colleague who lifts or increases a budget can let a halted turn carry on in a self-hosted Claude Managed Agents session that had reached its budget. To rule this out after unpausing, you don't have to pause the agent a second time. Save a copy of the session's files first, because the step is permanent and may cost `/workspace`, and then archive the session.